**`--header` and `--protocol-era` alongside a server file**

`--header` (HTTP headers for an HTTP/SSE server) and `--protocol-era` (the protocol era to negotiate) behave differently across Model Context Protocol (MCP) Inspector clients when a `--catalog` or `--config` file is also given. The web client rejects either flag in that combination. The CLI and TUI accept them and apply the values on top of the file's settings.

```bash
mcp-inspector --tui --config ./mcp.json --protocol-era modern
```